**My workflow logs in to the MCP Registry without errors. What's the command that actually pushes the server?**

Run `./mcp-publisher publish`. Logging in is a separate step, so a GitHub Actions workflow needs the publish step after it:

```yaml
- name: Publish server to MCP Registry
  run: ./mcp-publisher publish
```

In the example workflows this is the final step, and it is identical whether you authenticated with OIDC (`./mcp-publisher login github-oidc`, the recommended method) or with a personal access token (`./mcp-publisher login github --token ${{ secrets.MCP_GITHUB_TOKEN }}`). The `./` prefix refers to the `mcp-publisher` binary extracted earlier in the job. Note that the MCP Registry is in preview, so breaking changes or data resets may occur before general availability.